**Q: I'm new to the commercial-legal plugin in Anthropic's claude-for-legal repo. When I run `/commercial-legal:escalation-flagger`, who does it tell me to go to? Just "legal leadership"?**

No, the skill rules out that phrase. Its instructions tell Claude to name a specific person or role, drawn from your team's practice profile at `~/.claude/plugins/config/claude-for-legal/commercial-legal/CLAUDE.md`, which holds the escalation matrix (the table of who can approve what). When the matrix has nobody listed for the issue at hand, Claude is told to say so in words like these: "The escalation matrix doesn't cover [situation]. Suggest asking [GC name] who owns this." GC stands for general counsel.